**Q: Since it's all Amazon anyway, do I reach Claude Platform on AWS with one of the Bedrock clients?**

No, Claude Platform on AWS has its own SDK client, `AnthropicAWS`. The `AnthropicBedrockMantle` and `AnthropicBedrock` clients belong to the two Amazon Bedrock integrations. Claude Platform on AWS uses SigV4 authentication and also supports short-term API keys, and there is a documented order of precedence among credentials. Your configuration needs attention in two more places: the `workspace_id` setting and the platform's region requirements. The `AnthropicAWS` client for each language and all of these settings are explained at `https://platform.claude.com/docs/en/build-with-claude/claude-platform-on-aws.md`.